A 1-hour cache block, used with Claude's Message Batches API, pays off most when the prefix is written once before the bulk of the work is sent. The procedure for prompt caching has three steps:

1. Collect the message requests that have a prefix in common.
2. Submit a batch holding just one request, which contains that prefix and a 1-hour cache block. That request writes the prefix to the 1-hour cache.
3. Submit the remaining requests as soon as the first batch has finished.

Step 3 depends on knowing when the first job completes, so you have to monitor it. Cache hits in batches remain best-effort.